**Q: What are the exact tool names for social posting in the OpusClip Claude plugin, and is there one for backing out of a scheduled post?**

The OpusClip plugin for Claude lists six tools for social publishing:

```
opusclip_list_social_accounts
opusclip_create_social_copy_job
opusclip_get_social_copy_job
opusclip_create_post_task
opusclip_schedule_publish
opusclip_unschedule_publish
```

The counterpart to `opusclip_schedule_publish` is `opusclip_unschedule_publish`, which is the name to look for when backing out of a scheduled post. Two of the tools form a create-and-get pair for social copy jobs, social copy being the text written for a post. The remaining two are named for listing social accounts and creating a post task. According to its Claude marketplace listing, OpusClip schedules or publishes clips to your connected social accounts from chat.